Raising effort to its top levels can break a request that worked a moment earlier. Take a Claude Haiku 5.5 call on the Claude API with thinking turned off: once its effort goes from `high` to `xhigh` or `max`, the response becomes a 400 `invalid_request_error`. Claude Opus 5 and Claude Sonnet 5.5 reject the same combination. The developer either returns effort to `high` or lower, or keeps the higher level and uses adaptive thinking by omitting `thinking` or sending `{"type": "adaptive"}`. The field that carries the effort level is `output_config.effort`.

```json
{
  "thinking": {"type": "disabled"},
  "output_config": {"effort": "xhigh"}
}
```

The fields above are the rejected combination on Claude Haiku 5.5.